An invoice that exists only in the ledger can still get an Airwallex pay link if the owner asks for one. Creating it is never a standalone action: it happens within the owner's approval of the reminder batch. The request supplies `title`, `amount` and `currency`, puts the ledger invoice number in `reference` and `metadata`, and includes no `shopper_email`. The call is `create_payment_link`, as specified by invoice-chase, a skill in Anthropic's Small Business plugin.